Showing every part of a shared screen calls for letterboxing without cropping, which in the Zoom Video SDK for Windows means `ZoomVideoSDKVideoAspect_Original`. Filling the window suits a camera share, at the risk of cropped edges, and the mode for that is `ZoomVideoSDKVideoAspect_PanAndScan`. In the sample code of the Zoom plugin's video-sdk skill, the chosen `aspect` value is passed along with the window handle when subscribing to the share canvas:

```cpp
ZoomVideoSDKErrors ret = shareCanvas->subscribeWithView(
    mainShareWindow_,
    aspect
);
```